Hannah, a designer at a university, positioned graphics for a full meeting layout in her department's Zoom app. She now needs a badge on each lecturer's own video and is unsure whether her x and y numbers mean the same thing there.

The two modes of the Zoom Apps Layers API measure differently, as the partner-built Zoom plugin for Claude explains. Immersive mode, which controls the entire meeting view, uses CSS pixels. Camera mode, which overlays the user's own camera feed, uses raw pixels based on the renderTarget, the virtual camera frame size, whose default is 1280x720. Hannah should read that size from the object returned by `zoomSdk.config()` and place the badge within it:

```javascript
const rtWidth = config.media?.renderTarget?.width || 1280;
const rtHeight = config.media?.renderTarget?.height || 720;
```

The plugin's example passes these two values as `width` and `height` when a drawing fills the whole frame.